Omar keeps a spreadsheet of how many tokens each memory-cleanup job consumes for his agency's clients. His logger saves the numbers the moment a job reaches any end state, and a few rows later turn out not to match.

The mismatched rows fit one documented case. These jobs are dreams in the Claude API's Dreams API, a beta that needs the `dreaming-2026-04-21` header. Each dream carries a `usage` object, of type `BetaDreamUsage`, with its token counts. Those counts stop changing once `status` is `completed` or `failed`. A cancel is the exception: after one, the counts can keep changing, although `canceled` is a final status. Omar's logger can treat `usage` as settled for `completed` and `failed` dreams. For a `canceled` dream, it should mark the figures as provisional and read them again later.